**Searching targets and checking allowed chaos actions**

Hosts, containers, Kubernetes workloads and cloud resources are what Steadybit calls targets. To find them, Claude can search with Steadybit's query language and then look at each target's attributes. Claude can likewise check which chaos actions a user's teams are permitted to use and look through environments, teams and services. These discovery functions come from the Steadybit connector in the Claude marketplace.